Empty replies occasionally confuse the QA assistant for a gym's class-booking app. It uses async tools on the Claude Messages API and answered test job 12 with a running result (`status: "running"`). Claude's response was empty, the app left it out of `messages`, and then the job finished.

The last `user` message is still the end of `messages`, and a message holds one result per call. Replace the first running result with the final result alone:

```json
{
  "role": "user",
  "content": [
    { "type": "tool_result", "tool_use_id": "toolu_01", "content": "Job 12: 227 passed, 1 failed: test_login" }
  ]
}
```

Any other blocks in that message stay as they are. That includes the answer to a call of the wait tool, which says how that wait ended. If requests send `thread`, check that field's limits before changing an earlier message.